**`max_tokens` at 64,000 for cut-off attempts**

`max_tokens` caps the output of a Claude API request, and an attempt that reaches the cap ends with `stop_reason: max_tokens`. The fix for attempts ending this way is to raise `max_tokens` to 64,000. In Anthropic's tests, cost per solved task did not rise at that setting, and only 7 of about 18,000 turns were longer. Those results are internal and directional, so confirm them on your own workload.